Writing onboarding notes for a board-game rules assistant, a developer needs the exact order of steps for getting Anthropic to encrypt the studio's Claude data with a key that the studio keeps.

On Claude Platform this is a customer-managed key. The organization needs access to the feature, and an Organization Admin does the attaching.

1. Create the key in AWS KMS, Google Cloud KMS or Azure Key Vault, and register it with Anthropic by following the guide for that service.
2. In the Claude Console, go to the Data retention page (https://platform.claude.com/data-controls/retention) and select the workspace at the top.
3. Select the key under **Encryption key** and save.

Steps 2 and 3 repeat for every workspace that will use the key. Attaching is permanent and is best done before the workspace serves traffic. A workspace using customer-owned storage needs a storage destination connected first.